**Q: New to MCP here. If my server has a cart that lasts across several tool calls, who remembers which cart we're on, the model or my server?**

The job is shared. In the stateful-tool pattern from the Model Context Protocol (MCP) specification 2026-07-28 (non-normative guidance), a creation tool returns an identifier called a handle, and later calls pass it back:

```jsonc
// → tools/call
{ "name": "create_basket", "arguments": {} }

// ← result
{
  "content": [{ "type": "text", "text": "Created basket bsk_a1b2c3" }],
  "structuredContent": { "basket_id": "bsk_a1b2c3" }
}

// → tools/call
{
  "name": "add_item",
  "arguments": { "basket_id": "bsk_a1b2c3", "sku": "..." }
}
```

The model is responsible for carrying `basket_id` forward. Your server stores the cart contents under that key and looks them up on every call. These snippets are abbreviated: real requests MUST also include the required `_meta` fields.